**`thinking.display` and Claude's reports on async calls**

The `thinking.display` setting matters to applications that use async tools on the Claude API. On some Claude models, text written ahead of a tool call, a `wait` call included, can be returned in a `thinking` block where a `text` block might be expected. Those models leave the block empty at the default value of `thinking.display`. A report on one finished call that precedes a `wait` for another call is exactly this kind of text.